Marisol runs the office of a small architecture firm, and her contractor is building a browser agent that attaches drawings to a permit website. The contractor needs to know what a request to attach files looks like.

In the Claude Messages API, that request is a `BrowserFileUploadToolUseBlock` with `name: "file_upload"`. Its `input` is a `BrowserFileUploadInput`, which sets the value of a file-input element to one or more files. Two rules apply. The `target` must be an element reference, returned by a prior `read_page` or `find` result. At least one of `paths` or `document_ids` is also required.

```json
{
  "target": {"type": "ref", "ref": "ref_7"},
  "paths": ["/drawings/site-plan.pdf"]
}
```

`paths` lists files on the browser executor's filesystem. `document_ids` refers to files the harness has staged, for deployments where the browser executor cannot read the caller's filesystem.